**Q: I'm adding a README to one of the projects in anthropics/claude-quickstarts. The SDK client naming rule only covers real code, so a README snippet can call it `anthropic`, right?**

No, README snippets are covered too. The repository's development guide, CLAUDE.md, requires every Anthropic SDK client instance in every quickstart to be named `client`, and it applies the rule to source files and to code snippets in READMEs and guides alike. In TypeScript the instance is created like this:

```typescript
const client = new Anthropic();
```

The Python form is:

```python
client = Anthropic()
```

Rename the variable in your README example to `client` so that it matches the convention.